# Worked example: request options for Claude Sonnet 5.5 on Claude Models on Google Cloud (Anthropic managed)

A developer is preparing a tool-using assistant on Claude Sonnet 5.5, on the Google Cloud platform that Anthropic operates. She wants four options and checks each one.

**US-only inference.** Left unset, the data residency parameter `inference_geo` is `"global"`. She looks for a workspace-wide switch, but the workspace's geo settings are read-only on this platform. The value goes into every request body, and she budgets 1.1x the price:

```json
{
  "inference_geo": "us"
}
```

**Refusal fallback.** Server-side `fallbacks` is in beta here, and the `"default"` form is included for Claude Sonnet 5.5. That form goes with the beta `server-side-fallback-2026-07-01`. Her backup plan, should the API reject the field, is to drop it and add the SDK's `BetaRefusalFallbackMiddleware`.

**Streaming tool input.** Fine-grained tool streaming is supported on the platform, so she tries `eager_input_streaming`. Should it return a 400, she will leave the field off.

**Changing effort mid-conversation.** Per-message `effort`, carried in a system message's `output_config`, is in beta here for Claude Sonnet 5.5. A later model change stays possible, because the beta on this platform also covers Claude Sonnet 5.6, Claude Haiku 5.5, Claude Opus 5, Claude Opus 5.5, Claude Opus 5.6, Claude Fable 5.1, Claude Fable 5.2, Claude Mythos 5.1 and Claude Mythos 5.2.